The `/legal-clinic:build-guide` skill, in the legal-clinic plugin of Anthropic's claude-for-legal repository, states the limit of a practice-area guide in one line: "The guide changes posture, not guardrails." Posture is how much a skill does versus the student. According to the skill, a guide cannot make a student skill skip the AI-assisted header, the confidence flags or the verification prompts, because those three are shared-guardrail baselines.